# Worked Example: From Quarterly Report to MP4 with Claude Motion

Priya runs internal communications at a company on a Claude Team plan. She wants a short animated summary of the quarter for the next all-hands. Claude Motion, the Claude feature for short animations, is in beta on Team and Enterprise plans.

**Step 1: Start in a chat.** No special workspace is required, because any Claude chat can produce an animation. Priya attaches the quarterly report and writes: "Turn this quarterly report into a 30-second explainer for our all-hands. All employees will watch it on the big screen." She could also have selected "Output" in the message box and picked "Motion."

Her request names the audience, the place where it will play, and an approximate length, all of which lead to better results. The attachment means Claude builds the animation from her own report.

**Step 2: Revise.** The second scene goes by too fast, so she types, "Slow down the second scene." A colleague spots an outdated figure, and she follows with, "Change the Q3 number to 18%." Asking Claude in the chat is one of two editing routes. The other is adjusting the animation herself in the editor.

**Step 3: Download.** To get a file for the meeting, she clicks "Export" and chooses MP4.

**Step 4: Come back later.** A week afterward she needs the animation again. She opens the **Artifacts** tab, where Claude saves every animation she creates.